**Streaming JSON from Claude, and some fields land in a single chunk. Bug?**

No, that is expected. With JSON outputs (a response constrained by the schema in `output_config.format`), a long string usually streams word by word after its first 200 bytes, but three kinds of value can show up whole:

* A list whose items are strings or numbers.
* A string whose schema uses `enum`, `const`, `format`, or `pattern`.
* Any long string, when you call Claude through Amazon Bedrock or Claude Models on Google Cloud (Google managed).

The first two depend on your schema, and the third depends on the platform. If your interface displays fields as they stream, write it so that a complete list of tags, or a whole long description on Amazon Bedrock, can appear in one step.